**Clearing stock below cost with the commerce-agents merchant agent**

An operator may deliberately decide to sell goods below cost in a clearance, and Anthropic's commerce-agents leaves room for that choice. When a promotion pushes an item under its floor price, the change is still staged, and an attached note identifies both the item and its floor. Ordinary price updates get no such allowance and are rejected under the floor. The ledger produces the note from the `PricingContext` of each target, which has to be supplied through the `pricing=` argument at staging time.